**Q: The same Claude batch job finished fast on Monday and dragged on Tuesday. What decides the duration, and what's the worst case?**

Processing time in the Message Batches API depends on three things: the size of the batch, current demand, and your request volume. Most batches finish in under an hour, but one can take up to 24 hours, and it can expire without completing in that time.

Long responses deserve extra planning. With extended output, the batch-only beta enabled by the `output-300k-2026-03-24` header, a single 300,000-token response can take over an hour by itself. If your job uses it, plan the batches around the 24-hour processing window.